**Q: Before I assign owners, what does the org-level EFS setup involve for a company that serves Claude to its own customers? I need to know which pieces to hand out.**

Three pieces: the terms, the bucket, and the workspaces. All three are handled in one guide, "Set up your organization", which is the organization setup guide for companies offering Enterprise Frontier Safeguards (EFS) to their customers:

https://platform.claude.com/docs/en/manage-claude/enterprise-frontier-safeguards/platforms-set-up

EFS is a beta offering, available under your agreement with Anthropic. Confirm too that you're on the right path. A company that doesn't serve Claude to customers follows "Set up Enterprise Frontier Safeguards on Claude Platform", and one whose customer traffic runs on another platform begins with "EFS availability".